`/ip-legal:clearance`, the trademark clearance skill in Anthropic's claude-for-legal repository, gives full citations for three US likelihood-of-confusion tests. For the TTAB and the Federal Circuit it cites *In re E. I. du Pont de Nemours & Co.*, 476 F.2d 1357 (C.C.P.A. 1973), with 13 factors. For the Second Circuit it cites *Polaroid Corp. v. Polarad Electronics Corp.*, 287 F.2d 492 (2d Cir. 1961), with 8 factors. For the Ninth Circuit it cites *AMF Inc. v. Sleekcraft Boats*, 599 F.2d 341 (9th Cir. 1979), also with 8 factors.